The Regulatory Counsel Plugin, named regulatory-legal in Anthropic's claude-for-legal GitHub repository, watches regulatory feeds, diffs new regulations against a team's policy library and surfaces the gaps it finds. It also learns the user's materiality threshold, meaning the line between a change that matters to that user and one that does not, so that it doesn't alert on every commissioner's speech. The plugin is wired for three kinds of input: the Federal Register API, direct regulator feeds and CourtListener.